**Finishing the link between Slack and a Claude organization**

For Claude Tag to appear in a Slack workspace with a profile of its own, much as a new member would, the workspace and the Claude organization have to be paired. With the code from Slack in hand, an Owner enters it on the Claude Tag setup page in the field labeled `Paste the pairing code`. Acceptance is confirmed by the words `Connected to` and the workspace's name. The last action is the `Pair workspace` button.